First drafts of a competitive map usually contain stray bullets, according to the workflow's instructions, so a check follows the writing of `<workdir>/waypoints/competitive_map.md`. Lines that open with `-`, `*` or a number and dot, plus a space, are found, and those outside "Other programs", Gaps and Sources become sentences or table rows until a fresh search turns up none. Lines opening with `**` aren't bullets. The map's inputs are `waypoints/enumeration.json` and `waypoints/findings.json`. This sequence belongs to the asset-comps synthesis phase in `anthropics/life-sciences`.